**EFS sounds like extra protection, so it must be the safest home for our clinical workload with PHI, right?**

No. Protected health information (PHI) must stay out of any workspace that has Enterprise Frontier Safeguards (EFS) turned on. EFS, a beta feature, isn't among the HIPAA-eligible services, and your Business Associate Agreement (BAA) with Anthropic doesn't extend to it. That holds on Claude Models on Google Cloud (Anthropic managed).

Run the PHI workload in a separate organization that has HIPAA readiness turned on, which itself requires a BAA with Anthropic. A second workspace in the same organization won't do, because an organization with HIPAA readiness on can't get EFS.